**Hardening an MCP gateway for self-hosted Claude Managed Agents. My template has two defaults: one-time-use `jti`, and token pass-through to backend tools. Keep them?**

Turn both off. The agent token is the short-lived JWT that your Managed Agents server signs for each tool listing or tool call, and a single listing or call can take several requests that all carry the same token. A gateway that treats `jti` as one-time-use would refuse the later requests of a legitimate call, so accept a `jti` that you have already seen.

Pass-through has to go as well. The gateway calls each tool with its own credential and never hands the agent token on. Whoever holds that token can act as the agent at its audience until it expires.